Anthropic's StockPilot `supplier-selection` skill assigns every candidate supplier a weighted score:

```
score = 0.5 × (1 − norm_price) + 0.3 × (1 − norm_lead_time) + 0.2 × reliability
```

Here `norm_price` and `norm_lead_time` are price and lead time min-max normalized to [0,1] across the candidates, where 0 is best. The highest score wins, subject to two conditions: supplier-specific overrides are applied after the score is computed, and the score is ignored when the order is flagged expedite.